After an IT policy change at an engineering consultancy, a Cowork plugin that Farid relies on can no longer reach its service. His other connectors are unaffected.

The change was turning on the `requireCoworkFullVmSandbox` managed setting. Model Context Protocol (MCP) servers that a plugin adds, including its connectors, usually sit outside the virtual machine (VM) where Cowork runs shell commands. In some setups, such as when that setting is on, Claude might start those servers in the VM or contact them from it. The network settings then apply to that traffic, and any host that isn't allowed is blocked.

The consultancy is on an Enterprise plan, so Farid asks the admin to allow the service's host, for example under **Additional allowed domains** in **Organization settings > Capabilities**. This explanation wouldn't fit an organization that deploys Claude Desktop with its own model provider, because Claude Desktop then ignores `requireCoworkFullVmSandbox`.